**The input that a Claude Code status line script reads**

The status line is a bar at the bottom of Claude Code that runs a shell command of your choice and displays what the command prints. Claude Code sends that command the session's data as a single JSON object on stdin.

The top-level keys include `cwd`, `session_id`, `session_name`, `prompt_id`, `transcript_path`, `model`, `workspace`, `version`, `output_style`, `cost`, `context_window`, `exceeds_200k_tokens`, `prompt_cache`, `fast_mode`, `effort`, `thinking`, `rate_limits`, `vim`, `agent`, `pr` and `worktree`. Several of them can be missing from a given payload.

Related values are grouped in nested objects:

- `model` has `id` and `display_name`, for example `"claude-opus-5-5"` and `"Opus"`.
- `workspace` has `current_dir`, `project_dir`, `added_dirs`, `git_worktree` and `repo`, and `repo` in turn has `host`, `owner` and `name`.
- `cost` has `total_cost_usd`, `total_duration_ms`, `total_api_duration_ms`, `total_lines_added` and `total_lines_removed`.
- `context_window` describes token use and nests one level further:

```json
"context_window": {
  "total_input_tokens": 15500,
  "total_output_tokens": 1200,
  "context_window_size": 200000,
  "used_percentage": 8,
  "remaining_percentage": 92,
  "current_usage": {
    "input_tokens": 8500,
    "output_tokens": 1200,
    "cache_creation_input_tokens": 5000,
    "cache_read_input_tokens": 2000
  }
}
```

A value can be unavailable in two ways. Some keys are left out of the JSON altogether, and others are present with the value `null`. The second case applies inside `context_window`: `current_usage` can be `null`, and both `used_percentage` and `remaining_percentage` can be `null` early in a session. A script should use conditional access for keys that may be missing and fallback defaults for values that may be `null`.